When a request is refused in a mobile fan fiction editor, the screen shows a "try another model" button. Writers often tap it after a coffee break, and the developer notices that late taps cost far more than immediate ones, even though the same cached manuscript is involved.

Timing explains it. The app runs on Claude Fable 5.2 with fallback credit, a Claude Platform beta enabled by the header `fallback-credit-2026-07-01`. Each refusal carries a credit token that lets the retry bill previously cached tokens at the fallback model's cache read price. That token expires after 5 minutes, and a retry sent after that pays the cache write price. A retry served at the normal price is never credited afterward. The developer changes the app to send the retry as soon as the refusal arrives, which keeps it inside the 5-minute window.